**I keep hearing about agents assembled mostly from skills. Is that already standard across the industry, or is it just a few companies experimenting?**

Andrew Qu, Vercel's Chief of Software, did not consider it standard when Anthropic interviewed him. Asked whether teams were starting to build whole agents out of skills, he said, "Internally, yes, though it still feels new." He described a lot of Vercel's own work as skill-based, producing agents that are heavier on markdown and resources. About the wider field he offered a prediction: "I don't think it's a big industry-wide thing yet, but I think it will be." Skills here means agent skills in the format Anthropic published as an open spec, which Qu's skills.sh registry builds on.